**One new rule touches several of our policies. Can regulatory-legal's `/policy-redraft` handle them all in a batch and then apply the changes?**

It can't do either. The `/policy-redraft` skill in Anthropic's claude-for-legal repository works on the principle "One gap, one policy, one memo." It does not produce multi-policy redrafts, and it does not produce the "apply" workflow that would put a redraft into the approved policy.

The skill's file describes two commands as future skills: `:package`, for multi-policy fan-out, and `:apply`, which would have an approval gate. Under `/policy-redraft`, each memo covers a single policy, and applying the redraft remains the policy owner's action.